A bookkeeping agent reconciles a shop's accounts one month at a time. When March is closed, its line-by-line detail no longer matters, and the Python developer wants to shrink the conversation at exactly that boundary.

The tool runner, the SDK's beta helper that runs Claude's tool loop automatically, can compact when he chooses. After closing a month he calls `compact_before_next_turn()`, available in `anthropic` 1.7.0 and later. The counterpart in `@anthropic-ai/sdk` 0.127.0 and later is `compactBeforeNextTurn()`.

Both methods need the beta `compact-2026-09-04`. That is a different beta from `compact-2026-01-12`, which belongs to server-side compaction through a `compact_20260112` edit in `context_management`. He should confirm that his model and platform are covered: the Availability section of `https://platform.claude.com/docs/en/build-with-claude/compaction-on-demand` names them.